Verified review is a check that Anthropic may apply to an MCP connector listing in its directory of Claude plugins and connectors. During this review, a reviewer tests each of the connector's tools against the connector pre-submission checklist. It is an escalation that Anthropic chooses to make. By default, a submitted connector is scanned automatically for policy compliance and approved as a Community connector.